**Q: I went looking for a real-time streaming endpoint in Zoom AI Services Scribe and came up empty. Am I right that there isn't a documented one?**

That is right. The `scribe` skill in the partner-built Zoom plugin for Claude states that Scribe does not expose a documented real-time streaming API surface. The endpoints it lists are a synchronous single-file call and asynchronous batch jobs.

If a user asks for actual live stream ingestion, low-latency continuous media or server-push media transport, the skill tells Claude to route to the plugin's `rtms` skill, which handles real-time live transcript and media work. Scribe can imitate streaming through repeated uploads of short microphone chunks, but the skill calls that a fallback demo pattern and not a substitute for `rtms`.